The head of a university chemistry department has noticed that few of his faculty use AI in their research. He wonders whether they dislike the idea or whether something else holds them back.

Anthropic's internal research, reported in the foreword of its Claude Science product guide, points to the second explanation. The findings came from interviews with researchers across chemistry, physics, biology, and computational fields. In that research, 91% of scientists wanted more AI in their research, while 79% named trust and reliability as their number-one barrier to adoption.

Read together, the two figures say that appetite was high and that confidence in the results was the main obstacle. When the department head raises this at a faculty meeting, he should describe the numbers as Anthropic's own interview-based findings, and he can ask his colleagues whether trust and reliability rank first for them too.